**Who decides whether the tunnel containers are secure enough?**

The operator does. Meeting an organization's security requirements is the job of whoever deploys an MCP tunnel for Claude Platform, a research preview feature, and Anthropic's compose file is offered as just one reference approach to adapt. The starting point is already hardened: all Linux capabilities are dropped, privilege escalation is turned off, filesystems are read-only, processes run as a non-root user, and each image is fixed by its SHA-256 digest. These measures cover the `setup`, `cloudflared` and `mcp-proxy` services of the reference Docker Compose deployment.